**Stopping thinking blocks from piling up**

With extended thinking on, thinking blocks build up over a long Claude API conversation and use tokens. Context editing, a beta feature at the time of the Claude Cookbook memory tutorial for Claude Sonnet 4.6 (May 22, 2025), can remove them automatically. The strategy for this job is `clear_thinking_20251015`, listed under `edits` in `context_management`. The tutorial stated one precondition: the call itself must enable thinking.

```python
client.beta.messages.create(
    betas=["context-management-2025-06-27"],
    model="claude-sonnet-4-6",
    messages=messages,
    thinking={"type": "enabled", "budget_tokens": 1024},  # required by the strategy
    context_management={"edits": [
        {"type": "clear_thinking_20251015",
         "keep": {"type": "thinking_turns", "value": 1}}
    ]},
    max_tokens=4096,
)
```